**Hearing replies, errors and permission requests in VS Code**

Someone following a Claude Code conversation in VS Code with assistive software can have replies announced live, along with status changes, errors and requests for permission. Moving through the conversation by heading, turn by turn, is possible too. These abilities shipped with Claude Code 2.1.236 as screen reader support for the transcript.